# The identity model of Claude Tag in Slack channels

Claude Tag, Claude working in a team's Slack channels, acts as itself by default. In a channel it uses its own service accounts rather than borrowing the access of whoever made the request.

| Where it acts | Account it uses |
|---|---|
| Slack | The Claude app |
| Code | The Claude GitHub App |
| Any other tool | The service account you provisioned |

Two consequences follow for a channel's shared work. First, every action taken through the channel's connections is attributable to Claude Tag, which keeps audit clean. Second, least privilege becomes a choice made at the moment each tool is connected.

Because the connections belong to the channel, everyone in it gets the same capability, and shared work comes out the same regardless of who asked. There is one addition: a member's own connectors can serve that member's own task, provided the member approves.

The model has a side effect on GitHub review. The Claude GitHub App is the author of pull requests that Claude Tag opens, so branch protection with required reviews still demands a human approval. GitHub, however, stops only a pull request's author from approving it. Under Legacy, the earlier Claude in Slack, the asker was the author and so was blocked. Now the asker isn't the author and can approve the change they requested. To guarantee that a second person looks at the work, set the branch protection rule to require two approving reviews and to dismiss stale approvals on new commits.